In late February 2026, the search kiosk at a public library stopped rewriting patrons' queries, while the nightly job that tagged new arrivals kept running. Both used small Claude models on the Claude API, but different ones.

The kiosk called Claude Haiku 3.5 (`claude-3-5-haiku-20241022`), which was retired on February 19, 2026. Requests to it on the Claude API returned an error from that date, although the model remained available on Amazon Bedrock and Google Cloud.

The tagging job called Claude Haiku 3 (`claude-3-haiku-20240307`). On the same day it was only deprecated, meaning that its end was announced, with retirement scheduled for April 20, 2026.

Anthropic recommended Claude Haiku 4.5 as the replacement for both models. The kiosk needed the switch immediately, and the tagging job needed it before April 20, 2026.